**When an MCP client should give up on a silent push stream**

Three heartbeat intervals without any message is the point at which a Model Context Protocol client SHOULD consider a push stream dead and reconnect using its cursor. With a granted `heartbeatMs` of 15000, that is 45 seconds, with counting starting at `notifications/events/active`. Over stdio the client instead notices a dead server when stdout reaches end of file, which leaves heartbeats the single job of advancing the cursor and lets servers grant longer intervals. SEP-3415, the Events extension proposal created 2026-10-05, pairs this rule with another: the client's default request timeout SHOULD NOT be applied to `events/stream`.